The business-pulse skill in Anthropic's small-business plugin instructs Claude to try every available connector, meaning each integration with an outside tool, and to scope its one-page report to whatever turns out to be connected. With a single connector the owner gets a partial pulse; with the full stack the owner gets the full picture. The skill also directs Claude to do the work of gathering data itself and not to ask the user for help finding it.